The median pull request in a developer's test collection is short, so she multiplied its token count by 200 and called that the budget for testing her Claude-powered code-review agent.

Figures built that way, from dataset medians or from surveys of historical logs, are routinely off by 2-4×. They don't reflect what the eval (the scripted, graded test run) really does: which mode flags are set, what state the cache is in, how many agentic turns each case takes and how many retries occur.

The Claude API skill's eval-building workflow bases the estimate on a pilot and on nothing else. She runs a handful of pull requests through the agent's real entry point, confirms that each result row has a populated `usage` field, and computes tokens per case and dollars per full run from those values.